For research on nonprofits and the funders connected to them, the Claude marketplace offers a plugin built around Candid's data. That plugin is called Candid, and its entry sits at claude.com/marketplace/plugins/candid. A person who wants Claude to help with this kind of research can follow the "Add to Claude" link shown on that page.